Human Resources is a plugin listed in the Claude marketplace on claude.com. According to its listing, it streamlines people operations across five areas: recruiting, onboarding, performance reviews, compensation analysis and policy guidance. The listing also presents it as a way to maintain compliance and to keep a team running smoothly. A user adds the plugin through the "Add to Claude" button on its marketplace page, which opens in a new tab.